Two system prompt blocks address early turn endings in Claude Fable 5.1. The autonomy block starts with:

```text
You are operating autonomously.
```

The second block carries this heading:

```text
# Delivering work
```

The first tells the model not to ask about work already requested and to carry out next steps it has stated; the second makes the user's request the scope of the deliverable. Both should be applied. Under a prompt length limit, the autonomy block alone retains most of the effect.